**Why preview events may be missing from a Managed Agents session**

Previews of an event that is still being produced exist only on a live stream connection that asked for them. A developer using Managed Agents (Claude API, beta) will never find `event_start` or `event_delta` in a session's event history, and will not see them on a connection to `GET /v1/sessions/{session_id}/events/stream` that did not opt in. Opting in happens per connection, by naming the event types to preview (`agent.message`, `agent.thinking`) in the query parameter `event_deltas[]`.